**If I watch the `review-notices/` prefix, will I catch every message Anthropic sends us about our cases?**

Not every one. In Enterprise Frontier Safeguards (beta), these messages are called Safety Notices. A Safety Notice concerns one or more of your Safety Cases (Anthropic's requests that you investigate a set of messages), or your organization as a whole. Only some notices are written as files, whereas the Safety Cases API lists all of them. Poll that API if you need the complete set.

A notice that does become a file lands in your Case bucket at `review-notices/<id>.json` on Amazon S3. In a Google Cloud Storage bucket set up with the Claude Console's Terraform file, the path starts with a folder named after your Anthropic organization ID. Anthropic never changes a notice file after writing it.